**Stalled and failed goals in Claude Code**

Thirty minutes or more of waiting on background tasks triggers a check-in from Claude as of Claude Code 2.1.234; before that, the goal waited indefinitely. Users who do not want these check-ins can set `CLAUDE_CODE_GOAL_CHECKIN_MINUTES=0`. The release also dealt with turns that end on an unrecoverable error, for example a context overflow, revoked auth or a credit balance that has run out: the goal no longer stays armed but is cleared, with a notice. Both behaviors are part of the `/goal` command.